**Glossary of on-demand compaction terms in the Claude API**

On-demand compaction is a beta feature that replaces a conversation's messages with a summary written by Claude. These are the names a developer meets in its requests and responses.

**`compaction` parameter.** The request field that asks for the summary. Its value is `{"type": "summarize"}`, and it accompanies the conversation in its current state.

**`compact-2026-09-04`.** The beta header for the feature. The summarization request needs it, and so does each later request whose `messages` carry the signed block. Sending it once and then dropping it is a mistake.

**`compaction` block.** The content block that the API returns. Apart from `type`, it has two fields, `content` and `signature`:

```json
{
  "type": "compaction",
  "content": "Summary of the conversation: ...",
  "signature": "EuYBCkQY..."
}
```

**`content` (of the block).** The summary, as text that a person can read. Being readable does not make it editable: the block goes back to the API exactly as it arrived.

**`signature`.** The block's other field. It stays with the block, unchanged, in all future requests.

**`stop_reason: "compaction"`.** The marker of a completed compaction. The object around it is a regular message with `"type": "message"` and `"role": "assistant"`.

**`usage.iterations`.** The list in which the token counts of the summarization call appear, in an entry whose `type` is `"compaction"`. In Anthropic's example response from `claude-opus-5-6`, the entry is `{ "type": "compaction", "input_tokens": 144, "output_tokens": 276 }`, while the top-level `input_tokens` and `output_tokens` are both 0.